**Q: I asked HubSpot's `query_crm_data` for "open deals" and got "Missing required field", with no hint which field. What does it want?**

It wants `sql`, its one required parameter, according to the connector notes in Anthropic's small-business plugin. The value is a HubSpot-dialect query: one object type per query, no JOINs, and `hs_object_id` as the id. Free text or any other parameter name produces that error, which does not name the field. Call `tool_guidance` first, and confirm property names with `search_properties`.

A simple filter such as open deals is easier with `search_crm_objects`. `get_crm_objects` cannot do it, since it takes explicit object IDs only; use it after the search if you need the full records.